An advisor who wants to act on a row of an alternative-investments brief has to know which system to open, and iCapital, Addepar and CAIS are not reconciled with one another. Those two points explain why, whenever several of these platforms return data, every number carries the name of the platform that supplied it. Blending the results into a single unlabeled list is ruled out, as is crediting one platform's number to a different platform. Claude receives these instructions from alts-brief, a skill within Anthropic's Claude for Financial Advisors plugin.